**Pasting keys inline for every provider looks simplest to me. Is that the intended way to set up Claude WIF issuers?**

Inline keys are meant for one situation: a provider that isn't reachable from the public internet. In Claude Platform's Workload Identity Federation (WIF), a federation issuer is a registered OIDC identity provider, and its `jwks` field tells Anthropic how to get that provider's signing keys. Choose per provider:

- Use `{"type": "discovery"}` when the provider serves `/.well-known/openid-configuration` at the issuer URL.
- Use `{"type": "explicit_url", "url": "..."}` when you want to name the JWKS (signing key set) endpoint directly.
- Use `{"type": "inline", "keys": [...]}` to upload the key set for a provider that the public internet can't reach.

The field is a discriminated union, so `type` decides whether `url` or `keys` accompanies it.